When a promotional credit covers a Slack channel's Claude Tag usage, the billed amount for that usage is $0.00, yet you can still see what it was worth at list price. Open `claude.ai/analytics/claude-tag` and choose a period that falls within the current month. The **Spend by channel** table then has two columns: covered usage appears as $0.00 in the **Billed** column and at its list price in the **List price** column.